Programmatic Tool Calling (PTC) lets Claude, through the Claude API, write code that invokes tools in the code execution environment. It fits tasks where multiple tool calls are needed in sequence or in loops across similar entities, such as checking expenses and budgets for each member of a team. PTC also fits tasks where computational logic can reduce what needs to flow through the model's context, since the code can process tool results before anything reaches the model.